**Claiming work yourself and letting the worker handle each item (Python)**

You can own the polling loop for a managed agent's self-hosted environment and still let the Anthropic Python SDK's async beta worker serve each session. For every `work` item the poller yields, five values go to `handle_item`: the work ID, environment ID, session ID, environment key and work secret.

```python
worker = client.beta.environments.work.worker(workdir="/workspace", tools=tools)

await worker.handle_item(
    work_id=work.id,
    environment_id=work.environment_id,
    session_id=work.data.id,
    environment_key=environment_key,
    work_secret=work.secret,
)
```

The session ID comes from `work.data.id`, and `tools` is your tool list. Since stopping the item is `handle_item`'s job, iterate `client.beta.environments.work.poller(...)` with `auto_stop=False`.